# Retrieving Files That Claude Generated in a Chat

During a Claude chat, the assistant can create files through tool use. The Claude API's Compliance API has an endpoint named "Download a Claude-generated file" whose job is to return such a file. What comes back is the file's binary content.

The request is a GET sent to `https://api.anthropic.com` at this path:

```
GET /v1/compliance/apps/chats/generated-files/{claude_gen_file_id}/content
```

Only one value in the path varies. `claude_gen_file_id` is a string that identifies the generated file, and a sample value looks like `claude_gen_file_abc123`. It is the endpoint's single path parameter, so the chat's own id does not appear in the download URL.

The chat id matters one step earlier, when a caller needs to learn which file ids exist. Those ids are reported by the chat messages endpoint of the Compliance API:

```
GET /v1/compliance/apps/chats/{claude_chat_id}/messages
```

In that response, each generated file's identifier sits in the field `chat_messages[].generated_files[].id`. The value found there is what gets substituted for `claude_gen_file_id` in the download path.

Retrieval therefore has two parts that use two different identifiers. The messages request is addressed by `claude_chat_id` and yields file ids. The download request is addressed by `claude_gen_file_id` and yields the bytes of one file that the assistant produced with a tool. A program that wants several generated files from a chat collects their ids from the messages response and sends one download request per id, since the download path holds a single file id.